A music school's lesson-booking backend is built with Maven, and Tariq is staring at its `pom.xml`, unsure which coordinates bring in a Claude client so the app can draft practice plans.

The Anthropic Java SDK for the Claude API is published on Maven Central as `com.anthropic:anthropic-java`. In Maven terms, the groupId is `com.anthropic` and the artifactId is `anthropic-java`. The Claude API Java quickstart pins version 3.27.0 and sets `maven.compiler.release` to 25, matching its requirement of JDK 25 or later:

```xml
<properties>
  <maven.compiler.release>25</maven.compiler.release>
  <project.build.sourceEncoding>UTF-8</project.build.sourceEncoding>
</properties>
<dependencies>
  <dependency>
    <groupId>com.anthropic</groupId>
    <artifactId>anthropic-java</artifactId>
    <version>3.27.0</version>
  </dependency>
</dependencies>
```

Since 3.27.0 is simply the version the quickstart uses, Tariq looks up the artifact on Maven Central, which lists the current one, before filling in the `version` element.